A litigation partner has a hearing next month and four jobs on her list. She needs case law research done, a read on the judge and the lawyers across the table, a check on the other side's expert, and a motion written. She wonders whether a single add-on for Claude covers all four. According to its listing in the Claude marketplace, the Trellis plugin does. The listing says it enables "legal research, judge and opposing counsel analytics, expert witness vetting, and motion drafting grounded in real precedent." The listing ties these uses to the data behind the plugin, since Trellis gives Claude direct access to state trial court dockets, rulings, verdicts and filings. She can add the plugin with the "Add to Claude" button on the listing page.